**Planning with one model and executing with another in Claude Code**

Working out an approach benefits from deeper reasoning, while carrying out an agreed plan is often a lighter, well-scoped job. Many Claude Code users split the work accordingly: Opus writes the plan and Sonnet does the execution. This is possible within a single session because changing models does not discard the conversation. Run `/model` between the two stages to make the change, and to see which exact versions your account offers.